**Q: I'm new to building Zoom Apps. Is there a way to have people authorize my app without kicking them out of Zoom to a browser?**

Yes. The partner-built Zoom plugin in Anthropic's knowledge-work-plugins GitHub repository has an example for this in its zoom-apps-sdk skill, titled "In-Client OAuth with PKCE". The pattern authorizes users without leaving the Zoom client, and the example calls it the "Best UX for returning users." PKCE is the part of the flow in which your backend generates a code verifier, sends a hashed challenge made from it, and presents the verifier when it exchanges the authorization code for tokens. The example file is `partner-built/zoom-plugin/skills/zoom-apps-sdk/examples/in-client-oauth.md`, and it includes both frontend code and an Express backend.